# Lab exercise: repair a coupon schema for the Claude API

The schema below is meant for structured outputs, which constrain Claude's JSON outputs and strict tool inputs (`strict: true`) to a JSON Schema. Find what breaks the rules before reading the solution. Some rules and limits differ on Claude 5.5 and earlier models.

```json
{
  "type": "object",
  "properties": {
    "code": { "type": "string", "pattern": "\\b(?!TEST)[A-Z]+\\d{2,4}\\b" },
    "percent": { "type": "integer", "maximum": 50 },
    "stores": { "type": "array", "items": { "type": "string" }, "minItems": 2 }
  },
  "required": ["code", "percent", "stores"],
  "additionalProperties": { "type": "string" }
}
```

## Solution

1. **The regex.** Word boundaries (`\b`, `\B`) are unsupported, and so are lookahead and lookbehind assertions like `(?!TEST)`. Backreferences (`\1`, `\2`) and complex `{n,m}` quantifiers with large ranges are also out. What remains is enough: full matching with `^...$` or partial matching, `*`, `+`, `?`, simple `{n,m}`, the classes `[]`, `.`, `\d`, `\w`, `\s`, and groups `(...)`. Write `"^[A-Z]+\\d{2,4}$"` and reject `TEST` codes in application code. Simple patterns work well, whereas complex ones might cause 400 errors.
2. **`maximum`.** Numerical constraints, including `minimum`, `maximum`, and `multipleOf`, return a 400 error. Delete the keyword and check the 50 limit after parsing.
3. **`minItems: 2`.** Only 0 and 1 are supported values, and array constraints beyond that return a 400 error. Set it to 1 and count the stores yourself.
4. **`additionalProperties`.** Objects must set it to `false`. A schema value like the one above is a 400 error.

For problems 2 and 3 there is another route, since most SDK helpers can transform a schema that uses unsupported constraints.